**`ClaudeSDKClient` in the Python Agent SDK**

`ClaudeSDKClient` is the class that a Python application opens to send more than one message to a Claude Agent SDK session. Each message goes to `client.query()`. A text message is passed as a string. A message with an image attached is passed as an async generator that yields user message dicts.

```python
from claude_agent_sdk import ClaudeSDKClient

async def main():
    async with ClaudeSDKClient() as client:
        await client.query("Explain in two sentences what a message queue does.")
        async for message in client.receive_response():
            print(message)
```